An engineering lead runs a team whose product depends on AI models that keep getting better in sudden jumps. She wants to hear how another company designs its systems for those jumps, including what went wrong along the way.

A Code with Claude session addresses this question. Its title is "Architecting for model step-changes," and it took the form of a fireside conversation between Guillermo Rauch of Vercel and Angela Jiang of Anthropic. According to the session description, the two unpack how Vercel architects for model step-changes. The description names three topics: the bets that paid off, the bets that didn't, and what becoming an "agent-pilled company" actually looks like inside a frontier platform team.

For the lead's purpose, the second topic covers her interest in failures as well as successes. The session's page on claude.com offers a recording that she can watch.